Printing a Claude Opus 4.6 reply from Amazon Bedrock in Java means streaming over the response's content blocks, flattening out the text blocks and printing each one. With the Anthropic Java SDK held at major version 2, the whole program is short:

```java
import com.anthropic.client.AnthropicClient;
import com.anthropic.client.okhttp.AnthropicOkHttpClient;
import com.anthropic.bedrock.backends.BedrockBackend;
import com.anthropic.models.messages.MessageCreateParams;
import com.anthropic.models.messages.Message;

void main() {
    AnthropicClient client = AnthropicOkHttpClient.builder()
        .backend(BedrockBackend.fromEnv())
        .build();

    MessageCreateParams params = MessageCreateParams.builder()
        .model("global.anthropic.claude-opus-4-6-v1")
        .maxTokens(1024L)
        .addUserMessage("Write a haiku about rain.")
        .build();

    Message response = client.messages().create(params);
    response.content().stream()
        .flatMap(block -> block.text().stream())
        .forEach(textBlock -> IO.println(textBlock.text()));
}
```

What routes the request to Bedrock is the builder's `.backend(...)` argument, `BedrockBackend.fromEnv()`.